A contractor joins a team whose pottery-studio class assistant calls `claude.googleapis.com`. The team lead goes looking among Agent Platform roles for something to assign, then hunts through Model Garden for the settings.

Both places belong to the other offering. That host means Claude Models on Google Cloud (Anthropic managed), which has three IAM roles of its own for granting access:

```text
roles/claude.admin
roles/claude.user
roles/claude.viewer
```

Its management console is the Claude Console at `platform.claude.com`, and you open it from the Google Cloud console. Inside the Google Cloud console, this offering shows up as the option labeled **Anthropic managed**, so that label is what the lead should look for.

Agent Platform IAM roles and the Claude models listed in Model Garden go with Claude Models on Google Cloud (Google managed), whose access is granted separately.